**Annotated listing: a refactoring agent with little reach beyond its environment**

Suppose an agent on Claude Managed Agents only needs to rework code and has no reason to look things up online. With the Anthropic Terraform provider (beta), the limits are written in two resources.

```hcl
resource "anthropic_beta_environment" "refactor" {
  name   = "refactor-env"
  config = { cloud = { networking = { limited = {} } } } # (1)
}

resource "anthropic_beta_agent" "refactor" {
  name  = "Refactoring Agent"
  model = { id = "claude-opus-5-6" } # (2)
  tools = [{
    agent_toolset_20260401 = { # (3)
      default_config = { permission_policy = { auto = {} } } # (4)
      configs = [ # (5)
        { web_fetch = { enabled = false } },
        { web_search = { enabled = false } },
      ]
    }
  }]
}
```

1. Limited networking restricts what the environment can reach. Three options can be added: `allowed_hosts`, `allow_package_managers` and `allow_mcp_servers`. They stay out unless the job requires them; this one, as described, requires none.
2. The model is an object with an `id` field, set here to `claude-opus-5-6`.
3. A `tools` entry is keyed by its type. The toolset's name becomes the key, which is one reason API request bodies should not be copied into Terraform: the shapes can differ.
4. Where the Claude API expects `{"type": "auto"}`, the provider expects `{ auto = {} }`. Under this policy a call may wait until the client approves or denies it.
5. Individual tools are adjusted in `configs`, where each entry is keyed by tool name. Setting `enabled = false` on `web_fetch` and on `web_search` turns those two off.

Other arguments for both resources are on their Terraform Registry pages.